**Q: For students who finish early, is it enough for the `k12-lesson-differentiation` teacher plan to describe an extra task?**

A: It is not. Under rule R5 of the Anthropic skill's social studies reference, the early-finisher task is called the anchor activity, and one that exists only as a description in the plan is a failure. It must be written in student-facing form in `shared.anchor_activity` and printed on every worksheet, as well as appearing in the teacher plan. The task has to be aligned to the standard and cannot be busywork. Examples include an additional source to analyze, a "so what?" extension question, or a connection to a current event.